**We want an admin page that lists our Managed Agents vault credentials. Will fetching them expose the raw tokens in the response?**

The API responses won't contain them. The secret fields that you supply to a vault credential in Claude Managed Agents are write-only, meaning that you can send them but they are never returned in API responses. Five fields behave this way:

- `token`
- `access_token`
- `refresh_token`
- `client_secret`
- `secret_value`

For your admin page, this means that API responses can't populate a "reveal secret" button, and you can't use the API to compare a stored value against another copy. If your team will need one of these values again elsewhere, keep it in your own systems when you supply it to the vault.